"None by default" is how Anthropic describes model training for Claude's organization plans, which are Team and both the self-serve and sales-assisted versions of Enterprise. Individual subscribers have a different arrangement. Whether someone uses Free or pays for Pro, Max or Ultra, Claude's pricing page gives model training on that plan as opt-out.